An online course platform generates study guides with five sections each. The developer's prompt describes how the opening section should look, with a bold key term followed by a two-line summary. With Claude Opus 4.8, section one is perfect and sections two through five use a different layout.

The cause is scope. Claude Opus 4.8 takes prompts literally, particularly at lower effort levels (the effort parameter trades capability for speed and cost), and it does not silently generalize an instruction from one item to the others. When an instruction is meant to apply broadly, the prompt has to say how far it reaches. One added sentence does that for the study guides:

```text
Apply this formatting to every section, not just the first one
```

The same habit applies to any other rule in the prompt that should cover all items.